A workload that already requires HIPAA readiness can still measure its prompts before sending them to Claude. The measuring step is called token counting, it gives an estimate of input tokens, and it runs on Claude Platform at `/v1/messages/count_tokens`. That endpoint's HIPAA status is Eligible. HIPAA eligibility should be kept apart from zero data retention eligibility, which token counting also has but with restrictions for Covered Models.